**Where should I declare a marketplace's token command so that Claude Code can refresh the catalog in the background without interrupting me?**

Put it in user settings, a `--settings` file, or a managed settings file on the machine. When a marketplace `url` source's `headersHelper` (the command whose JSON output becomes the HTTP headers) is declared in any of those three, Claude Code runs it without asking, including during a background marketplace refresh.

This applies to the command on the marketplace's `url` source, such as one in an `extraKnownMarketplaces` entry, and the marketplace URL must start with `https://`. A project's `.claude/settings.json` or `.claude/settings.local.json` behaves differently, since a command there waits for the workspace trust dialog to be accepted for that folder.